To make even continuously active Claude for Government members sign in again after a fixed period, an administrator sets a ceiling somewhere between 60 and 525,600 minutes, which is 365 days at the top end. No such ceiling exists until someone sets one. A lower level, for example an organization within a tenant, may introduce or tighten it but cannot go beyond what the level above permits. This control covers all products and appears on the **Config** page as **Maximum session length**.